In a regulated environment, verifying a change usually takes a larger share of tokens than writing it. The complexity of the certificate, the list of conditions a change must meet, is therefore one main cost driver in an AI-driven modernization. Three others are the share of code read compared with code changed, the new tests and test repairs the certificate calls for, and reconciliation with merges from other teams during the run. Anthropic's September 2026 code modernization guide names these four while noting that each effort differs.